**SDK-based context compaction and workflow quality**

SDK-based context compaction (`compaction_control` in the Anthropic Python SDK, 0.74.1 or later) leaves an agent with only a summary of its earlier conversation. In the November 24, 2025 Claude Cookbook demo, workflow quality was preserved because those summaries kept the critical state:

- ticket IDs
- assigned categories and priorities
- teams routed to
- overall progress status

All tickets were still properly classified, prioritized, routed and answered. This result describes that support-ticket run. The tutorial recommended server-side compaction for Opus 4.6.